Agents at an event-photography studio generated this week's shot lists and client summaries as downloadable files. The studio upgraded on Monday, took a backup just before that, and now plans to return to the earlier version tonight. The coordinator intends to fetch the files tomorrow morning.

Tomorrow is too late. In self-hosted Claude Managed Agents, Files API outputs written after the backup are lost when the database is restored. Any outputs that the studio needs must be downloaded while the new release is still running, which means before the team stops the stack and loads the backup.

The practical order is to list which outputs were written since the backup, download the ones worth keeping, and only then begin the restore. The restore also discards everything else that clients wrote since the backup started.